On Monday morning, the help desk at a logistics company fills with identical tickets: nobody can sign in inside the newly deployed Claude Office add-in. Mei-Ling, the desk lead, notices that the failure hits every employee rather than a few accounts.

Her company's manifest sets `entra_sso=1`, which means the add-in uses Entra single sign-on, and that setting requires Azure admin consent. The `/claude-for-msft-365-install:consent` command of the claude-for-msft-365-install plugin describes this exact symptom: until a Global Admin grants consent, NAA sign-in inside the add-in fails for every user in the tenant.

The fix is a single action. A Global Admin opens the consent URL that the command provides and clicks Accept. Because the approval is done once per tenant, Mei-Ling doesn't need to work through the tickets user by user or have each employee approve anything.